**Capacity planning before leaving Claude Fable 5**

One group of Claude Platform customers has an extra capacity step when upgrading from Claude Fable 5 to Claude Fable 5.2: those with a commitment covering their current traffic. The older model is supported under that arrangement and the newer one is not, so these organizations need a separate capacity plan for Claude Fable 5.2. The arrangement in question is Priority Tier.